**What was the control group for Anthropic's elapsed-time prompt results?**

There were several baselines among five configurations, all running Claude Opus 5.5 on the Claude API. "The changes" means an urgency sentence ("Time matters here…") plus a clock like `[elapsed 252s]` on each request.

1. Single agent at `medium` effort, the model's default.
2. Single agent at `low` effort.
3. Single agent at `medium` with the changes.
4. Team at `medium` without the changes.
5. Team at `medium` with the changes.

The team is a lead agent able to start same-model helpers through a tool. Every configuration shared the remaining settings: default adaptive thinking, production safety classifiers switched on, and `max_tokens` at 128,000 with streaming.